**Asking Claude for alt text through LlamaIndex**

Producing an alternative-text description of a picture takes one Python call once the image is loaded as LlamaIndex image documents. The March 2024 Claude Cookbook LlamaIndex multi-modal example pairs the instruction with the images and prints what comes back:

```python
anthropic_mm_llm = AnthropicMultiModal(max_tokens=300)
response = anthropic_mm_llm.complete(
    prompt="Describe the images as an alternative text",
    image_documents=image_documents,
)
print(response)
```

Text goes in `prompt` and pictures go in `image_documents`. The method that accepts both is `complete`, on LlamaIndex's Anthropic multi-modal LLM class `AnthropicMultiModal`.